**How to add a user profile and cache diagnostics to a Claude request in C#**

Both features are non-beta in the Anthropic C# SDK, so this procedure uses `client.Messages.*` and the `Anthropic.Models.Messages` namespace throughout.

1. **Obtain a profile.** Call `client.UserProfiles.Create(...)` to make a new user profile. For existing ones, `client.UserProfiles.Retrieve(id)` fetches a single profile and `client.UserProfiles.List()` lists them.

2. **Attach the profile.** Take the profile id that came back and assign it to `UserProfileID` on `MessageCreateParams`.

3. **Turn on cache diagnostics.** Set `Diagnostics = new() { PreviousMessageID = ... }`. The other types that go with this feature are `CacheControlEphemeral` and `ContentBlockParam`.

4. **Send the request.** Here `profileId` and `previousMessageId` are variables that your code already holds:

```csharp
using System;
using Anthropic;
using Anthropic.Models.Messages;

AnthropicClient client = new();

var response = await client.Messages.Create(new MessageCreateParams
{
    Model = "claude-opus-5-6",
    MaxTokens = 1024,
    UserProfileID = profileId,
    Diagnostics = new() { PreviousMessageID = previousMessageId },
    Messages = [ new UserMessageParam { Content = "Hello, Claude" } ],
});

Console.WriteLine(response.Usage.OutputTokens);
Console.WriteLine(response.StopReason);
```

5. **Read the result by its C# names.** The API's wire format uses snake_case, and the SDK exposes each field as a PascalCase property. That is why `output_tokens` appears above as `OutputTokens` and `stop_reason` as `StopReason`. Running `strings` over `Anthropic.dll` will not show the snake_case names, so convert a known wire name yourself and compile.

Extending this request later with vision, citations, search results or a mid-conversation system message requires no change of client path. Those features, along with request and response headers, are non-beta too.